**Q: Our backup of self-hosted Claude Managed Agents took a while to finish. If we restore it, do we only lose what clients wrote after it completed?**

No, the cutoff is earlier than that. A database restore in self-hosted Claude Managed Agents discards everything that clients have written since the backup started, so writes made while the backup was running are lost along with everything written afterward. When you estimate the loss, count from the backup's start time.

This data loss is the main cost of a restore, and the reason for restoring doesn't change it. It applies when the restore is part of rolling back an upgrade, and it applies equally when you restore without changing releases.